**Archiving the default workspace**

The default workspace of a Linked billing OAuth app (Claude Platform, beta) is the workspace in your organization where requests with customers' own access tokens run. Don't archive it once a customer is linked. Archiving revokes every OAuth token that runs in that workspace, and the action can't be undone.